# Practice problems: certificate decisions after an MCP tunnel token leak

These exercises concern a Claude Enterprise MCP tunnel. After a token leak, the engineer lists the expected certificate authorities (CAs), and an Owner compares the list with **Certificates** on the tunnel's page.

**1. The team tried a new CA, then went back to the old one. A proxy on an added host might still serve a certificate from the new CA. What goes on the list?**
The new CA's fingerprint is added.

**2. Nobody recorded that new fingerprint, and the proxy is running. One certificate is unmatched. Does the Owner revoke it?**
No. An unrecorded CA accounts for one certificate when three conditions all hold: a qualifying case applies (such as a failed or unfinished replacement, a lost CA, or a return to the old CA), a running proxy might still serve that CA, and its fingerprint isn't on record. The Owner then revokes no certificate on the tunnel, contacts the Anthropic account team, and still checks the tokens.

**3. Same situation, but no running proxy could be serving that CA. What changes?**
The exception no longer holds. If no cluster or host uses the certificate and no Owner recognizes it, it's unknown and gets revoked.

**4. The Owner finds a token that no cluster or host uses and no Owner recognizes. What follows?**
The Owner revokes it. An unknown certificate or token leads to the compromised MCP tunnel procedure, even where the exception blocked revoking a certificate.

**5. A CA still in use was revoked. Can it be added back?**
Requests on installs using it fail immediately, until an Owner adds it again or the engineer replaces it. If its key could be exposed, it must never be added again.